**Questions and answers: day-to-day use of Claude Code at the MacCoss Lab**

The MacCoss Lab at the University of Washington maintains Skyline, open source protein analysis software. These answers describe how principal developer Brendan MacLean and his team work with Claude Code.

*How does MacLean learn what broke overnight?*
A daily summary email generated by Claude Code is waiting before he starts work. It lists test failures, exceptions and open support threads from Skyline's nightly test infrastructure. Behind it is an MCP server, an integration that gives Claude access to real data. Claude wrote that server in Python, and its inputs are three separate relational data streams on a LabKey Server, team email, and code with release tags on GitHub.

*What guides Claude when a bug is investigated?*
MacLean wrote a debugging skill; skills are an open format for giving agents capabilities and expertise. Its purpose is to pull Claude away from what he calls "guess and test" mode and have it analyze the root cause before trying a fix. Skills can be triggered manually or automatically, so he attaches explicit conditions to his most critical ones. This one's description says "ALWAYS load when investigating bugs, failures, or unexpected behavior."

*Who writes the code?*
According to Anthropic's article on the lab, the developers came to barely write code themselves and largely instruct Claude Code. A former skeptic of agentic coding tools credited it after shipping a mobilogram pane, a plotting extension for visualizing ion mobility data.

*What carries over between sessions?*
MacLean's advice is that Claude's to-do lists and plans don't persist, while deliberately maintained context does, and that skipping this upkeep is why most developers plateau. "Invest in building and maintaining your context layer," he says. "And treat it like any other project artifact: version it, grow it, maintain it."